`Administrator policy requires a Cloud gateway sign-in on this machine` is shown when Claude Code exits before the user has signed in on a Claude for Government device (early access). A credential from earlier use is the likely cause: `ANTHROPIC_API_KEY` or `ANTHROPIC_AUTH_TOKEN` in the environment, an `apiKeyHelper` in the user's settings, or a saved Claude Console key. Remove the variable or the `apiKeyHelper` entry, or have the user sign out in a terminal, then start `claude` and sign in:

```
claude auth logout
claude
```